**`claude-lock.json` in the webhook demos**

`claude-lock.json` is the lockfile in which `ant apply` records resource IDs for the claude-quickstarts webhook demos. An ID is looked up by the file that declares the resource. This command prints the self-hosted environment's `env_...` ID:

```sh
jq -r '.resources["./environments/webhook-demo.yaml"].id' claude-lock.json
```

The next step is to mint a key for that environment in the Console, under Environments -> the environment -> Keys.